# How to Mark Totals and the Balance Check in a 3-Statement Model

These steps follow the formatting reference of the 3-statement-model skill, part of the model-builder agent plugin in the GitHub repository anthropics/financial-services. The reference requires bold numerical values on all total and subtotal rows, which distinguishes aggregated figures from individual line items.

1. **Income Statement (P&L) tab.** Bold Gross Revenue, Total Cost of Revenue, Gross Profit, Total SG&A, EBITDA, EBIT, EBT and Net Profit After Tax.
2. **Balance Sheet tab.** Bold the asset rows Total Current Assets, Total Non-Current Assets, Total Other Assets and Total Assets. Then bold Total Current Liabilities, Total Non-Current Liabilities, Total Equity, and Total Liabilities and Equity.
3. **Cash Flow Statement tab.** Bold Cash Generated from Operations Before Working Capital Changes, Total Working Capital Changes, Net Cash Generated from Operations, Net Cash Flow from Investing Activities, Net Cash Flow from Financing Activities and Closing Cash Balance.
4. **Remaining rows.** Scan the rest of the model. The named rows are a non-exhaustive list, and every other total, subtotal or summary calculation also gets bold.
5. **Balance Sheet check row.** This row sits below Total Liabilities and Equity and equals zero when the balance sheet balances. A zero displays in black or standard formatting, and any non-zero value is an error that displays in red. One way to produce this is the custom number format below.

```
[Red][<>0]0.00;[Red][<>0](0.00);0.00
```

The alternative is Excel conditional formatting with the rule "Cell Value ≠ 0" set to a red font.